**Briefing: Anthropic's own sessions at Code with Claude: Extended San Francisco**

Anthropic staff led several sessions at Code with Claude: Extended San Francisco on May 7, 2026. Boris Cherny, Head of Claude Code at Anthropic, was scheduled to lead the community general session in the morning. Three Anthropic-led workshops on the agenda were "How we Claude Code" with Thariq Shihipar, "Ship your first Managed Agent" with Gagan Bhat, and "Agents that remember" with Tina Vachovsky.

According to Anthropic, the workshops were adapted from internal material: it described them as the same hands-on sessions it uses to train its own technical staff, adjusted for attendees. It laid out the workshop content as five activities.

1. Ship a first managed agent.
2. Give that agent memory.
3. Write evals, short for evaluations, that move the score.
4. Compose multi-agent systems.
5. Put it all to the test in a live agent battle.

Taking part in person carried no charge, although space was limited and invitations went to existing applicants for Code with Claude. People without a place could not follow the event in real time, because Anthropic said it would not be livestreamed. The company stated instead that it would record the sessions and make them publicly available once the event was over.